**Error results in the browser use tool**

`is_error: true` marks a failed call in the Claude API's browser use tool (`browser_toolset_20260801`), a client toolset whose calls your application runs in its own browser automation, the executor. A failure goes back to Claude as an ordinary error `tool_result`. Besides the flag, the result holds text content that says what went wrong and echoes `"toolset_name": "browser"`. It carries no `browser_state` block, the block that otherwise reports tabs and state changes.

```json
{
  "type": "tool_result",
  "tool_use_id": "toolu_01LeUTyqkhRxBFq1QTG3pkwN",
  "toolset_name": "browser",
  "is_error": true,
  "content": "Error: Navigation refused. Only http and https URLs are allowed."
}
```